A helper function in a ceramics-studio booking app picks out "the signature header" from each incoming request, renames it, and discards the rest. Since the app began receiving notifications from Claude Managed Agents, the helper has returned nothing, because it looks for `X-Webhook-Signature`.

That single header is not the wire format of Managed Agents webhooks. Each delivery from Anthropic carries three headers: `webhook-id`, `webhook-timestamp` and `webhook-signature`. They are meant to be passed through untouched to the SDK's `client.beta.webhooks.unwrap()`, which performs the verification.

The developer drops the helper from this route and forwards everything. With the Python SDK in Flask:

```python
event = client.beta.webhooks.unwrap(
    request.get_data(as_text=True),
    headers=dict(request.headers),
)
```

The expression `dict(request.headers)` hands over the headers as they arrived, with no renaming or filtering. The first argument is the raw body, and the `whsec_` signing secret comes from the `ANTHROPIC_WEBHOOK_SIGNING_KEY` environment variable.